A logistics firm sets up a new area on Claude Platform for its route-planning assistant. The CTO can manage it immediately, the two developers can't get in, and the attempt to give the accountant a view of billing fails because no such option can be assigned.

Role inheritance explains all three results. The area is a workspace, a unit that separates API usage within an organization, and organization roles carry into workspaces in fixed ways:

* Organization admins automatically receive Workspace Admin access to all workspaces.
* Organization billing members automatically receive Workspace Billing access to all workspaces.
* Organization users and developers must be explicitly added to each workspace.

The CTO is an organization admin, so nothing is needed there. The developers have to be added to the new workspace. Workspace Billing cannot be manually assigned, so the accountant needs the organization billing role, which brings that access in every workspace.